**A temporary move from Pro to Max**

Unused time in a Claude Pro billing cycle is not lost when a web subscriber accepts a higher-tier gift; it becomes account credit. Meanwhile the account runs on the Max plan for as long as the gift lasts, and Pro picks up again afterward. All three effects follow when a Pro subscriber on the web redeems a Claude gift subscription for Max.